**Why Claude for Manufacturing Prints Its Numbers**

Claude for Manufacturing is a plugin in Anthropic's claude-plugins-official GitHub repository, published as a reference implementation that is not actively maintained. Its skills share a file, `shared/computed-figures.md`, titled "Computed figures — a number is printed, never retyped." Every skill in the plugin that reports a number is told to follow it.

The file is written against a specific failure. A skill does its work correctly and then composes the summary from memory. In the file's illustrations, the summary reports "eleven maintenance records" when the data holds six, "3.1× the control limit" when the division gives 2.36, and "five orders" when the file has six, with the customer's own order being the one missed. Each wrong figure is stated with total confidence, and the file points out that these figures are the first thing a quality manager or an estimator will check.

A related failure is called the "confident absence." Here the skill runs one search and declares that something does not exist: "The sister machine has no bearing history," or "There is no PM plan in the library." The record was there all along.

For numbers, the file's answer is a single rule: "Every count, total, ratio, percentage and "N of M" in user-facing output is produced by code run over the data in this session, and printed from that result." Retyping a number, rounding it from memory and paraphrasing it are all ruled out. Absences get a companion rule, under which a negative claim has to cite the exact query or filter that came back empty.